# Questions and answers on the example AssemblyAIClient

Step 6 of the Linux transcription bot guide in the Zoom plugin (GitHub repository anthropics/knowledge-work-plugins, folder partner-built/zoom-plugin) shows a C++ class, `AssemblyAIClient`, that links the bot to the AssemblyAI transcription service.

**Where does the client connect?**
Its `connect()` method opens a WebSocket to `wss://api.assemblyai.com/v2/realtime/ws?sample_rate=32000`. The API key travels in the `Authorization` header.

**What calls `connect()`?**
The caller is `TranscriptionAudioDelegate`, the Step 5 class that inherits from the Zoom Meeting SDK interface `IZoomSDKAudioRawDataDelegate`. It calls `connect()` in its constructor and `disconnect()` in its destructor.

**In what format does audio go out?**
The guide states that AssemblyAI expects base64-encoded audio. For that reason `send_audio` runs the raw PCM buffer through `base64_encode` and sends JSON of the form `{"audio_data": encoded}` over the WebSocket.

**Which incoming messages does the client use?**
Every message is parsed as JSON, but the handler acts only when `message_type` equals `"FinalTranscript"`. Messages of any other type produce no output and no database write.

```cpp
ws.on_message([](const std::string& message) {
    json result = json::parse(message);
    if (result["message_type"] == "FinalTranscript") {
        std::string text = result["text"];
        float confidence = result["confidence"];

        std::cout << "[TRANSCRIPT] " << text << " (confidence: " << confidence << ")" << std::endl;

        save_to_database(text, timestamp);
    }
});
```

**What is printed and what is stored?**
The handler reads two fields, `text` and `confidence`, and prints both. The database call receives the text and a timestamp; the confidence value is not passed to it.